A `b"..."` literal, the result of `.encode()` and a variable that holds bytes all have the type `bytes`. That type matters in one spot when the `anthropic` Python SDK is upgraded from 0.x to 1.x: direct HTTP calls on the client through `get`, `post`, `put`, `patch` or `delete`. Each of those calls needs review if the raw bytes are passed through the `body=` argument.